While reading a colleague's diff, Olu types a request for Claude's review into a comment attached to line 42. Nothing starts. He then edits an older comment in the thread to add the same request, with the same result.

Placement is the problem. The `@claude review` command for Code Review in Claude Code doesn't start a review when it sits in an inline comment, in a review body, or in an edit. Olu needs to post it again, at the start of a new top-level comment on the pull request:

```
@claude review
```

He also needs write, maintain, or admin permission on the repository. Afterward he looks for a **Claude Code Review** check run titled **Code review queued...** or **Code review in progress...**, since a 👀 reaction on the comment doesn't confirm a review.